An overloaded Claude API can be recognized by a number or by a name. The number is HTTP status 529, and the name is `"overloaded_error"`. SDK code may sort failures with either one, since the status code is available and all `APIStatusError` subclasses (the SDK errors for non-2xx responses) also carry the type string. In Python, TypeScript, Ruby and PHP the string comes from `.type`; Java calls the accessor `.errorType()` and Go calls it `.Type()`.